Removing a folder does not erase what Claude already found in it; those findings remain with the conversation, and the files involved are processed on Anthropic's servers. The access itself covers searching and reading, continues when the Mac is locked, and grants no ability to edit the folder's files. Unless "Always allow" is turned on, Claude is designed to ask beforehand. This is how folder access works in Claude Duet for Mac, where folders are added under Settings > This Mac. Team and Enterprise organizations govern it through their computer use setting.